Onboarding at a real-estate listing service has a step in which a broker supplies a token for a photo-hosting MCP server. The backend must store the token for the listing agent and then show the broker everything connected so far.

Claude Managed Agents (beta) handles both through the broker's vault, a store of secrets that Anthropic manages on the developer's behalf. Each secret in it is a credential. `POST /v1/vaults/{vault_id}/credentials` (CreateCredential) adds the token, here as a static bearer token, and `GET` on the same path (ListCredentials) lists the credentials in that vault for the confirmation screen.

```bash
curl "https://api.anthropic.com/v1/vaults/$VAULT_ID/credentials" \
  -H "Authorization: Bearer $ANTHROPIC_API_KEY" \
  -H "anthropic-version: 2026-10-21" \
  -H "anthropic-beta: managed-agents-2026-04-01"
```

The vault has to exist first, since its ID appears in the path; `POST /v1/vaults` creates it.